**Q: I'm an admin who pushes server-managed settings to Claude Code. If I flip a harmless feature switch, will my developers get the approval prompt again?**

Not on Claude Code 2.1.218 or later. That release, dated July 22, 2026, changed server-managed settings so that benign feature and cost toggles no longer triggered the settings-approval prompt. The change was limited to those benign toggles, so don't read it as removing the approval prompt for server-managed settings in general. If a developer still sees the prompt after a simple toggle change, have them run `claude --version` to check whether they are on a release older than 2.1.218.